For a Friday demo, an intern at a lawn care company has been told to prototype a chat assistant that answers service questions, ignores unrelated chatter and produces price estimates. She asks what to set up on her machine first.

Anthropic's customer support agent guide builds this kind of chatbot with Claude in Python: it answers product questions, stays on topic, and generates quotes through tool use. Following it has two prerequisites. The first is a Claude API key, set as the `ANTHROPIC_API_KEY` environment variable. The second is Python 3.10 or later.

Three packages are required, and one command installs them:

```bash
pip install anthropic streamlit python-dotenv
```

With her Python version confirmed, the key set under that exact variable name and the packages installed, she can work through the guide's car insurance example and adapt it to lawn care.